**Q: New to this. I stopped our Agent Proxy and the Claude Code session didn't start. Where on the runner's VM do I find the message confirming why?**

Search the recent lines of the runner's log for the phrase `the self-hosted agent proxy at`:

```bash
sudo journalctl -u claude-runner --since '5 minutes ago' | grep 'the self-hosted agent proxy at'
```

The check that sessions don't start without the self-hosted Agent Proxy (public beta) passes when the session doesn't start and this phrase appears in the runner's log or in the session's error. Start the proxy again once you've looked. Because an outage can interrupt running sessions, run this check last and only while no other runner uses the proxy. Runners that set `SELF_HOSTED_RUNNER_SKIP_AGENT_PROXY_CHECK=1` skip it.